`--verify`, the trajectory file, the lite report and the Summary tab all track the same value in the `/claude-api build-eval` report tooling for Claude apps: the eval's headline metric. That metric comes from the `metrics` list in `.claude/hillclimb/<flow>/_state.json`, as the first entry with `kind: "binary"` or, if none exists, the first entry. Whichever metric that rule selects is the one all four outputs follow.